Two people at a car-rental company can get into the Claude Enterprise settings, and a developer building a cost-per-branch report isn't sure which of them to message. The report reads usage figures, so it needs an Enterprise Admin API key, the credential a program uses to manage or report on a Claude Enterprise organization, with the `read:analytics` scope.

The scopes on the key settle the question. Creating one takes either the primary owner role or the organization owner role, but the two roles have different reach. A primary owner can select any scope. An organization owner is limited to Compliance API scopes, and only on a key for their own organization. Since `read:analytics` falls outside that set, the developer sends the request to the primary owner. Had the report needed only Compliance API scopes for that same organization, either person could have created the key.